**Is this call still unanswered?**

Before a custom tool sends an email that can't be recalled, it should ask whether its call already has a result. With async tools in Claude Managed Agents that can change over time: an agent's script can send a custom tool's result itself if its calls can use a credential that the API accepts for that. The Python reference client asks at the tool-use event and again at the confirmation echo, leaving the last check to tool code. All three read one set, named `closed`.

```python
if event.type == "user.custom_tool_result":
    closed.add(event.custom_tool_use_id)
elif event.type in ("agent.tool_result", "user.tool_result"):
    closed.add(event.tool_use_id)
elif event.type == "agent.mcp_tool_result":
    closed.add(event.mcp_tool_use_id)
```